**How can I tell from the object whether a Claude API environment has been archived? Also, are the dates Unix epoch numbers?**

Check `archived_at`. On a `BetaEnvironment`, the object returned by the beta call `POST /v1/environments`, that field is null if the environment has not been archived, and otherwise it holds the time of archiving.

The dates are strings in RFC 3339 format, not epoch numbers. There are three of them: `created_at` for when the environment was created, `updated_at` for when it was last updated, and `archived_at`. In a freshly created environment they look like this:

```json
{
  "archived_at": null,
  "created_at": "2026-03-15T10:00:00Z",
  "updated_at": "2026-03-15T10:00:00Z"
}
```